**Don't you need a special admin key to call the Claude Admin API? I thought nothing else worked.**

A Console Admin API key works, but it is one of three accepted credentials. The Admin API, which manages an organization's members, workspaces, invites, and API keys in code, takes any of these:

1. A Console Admin API key, recognizable by its `sk-ant-admin...` prefix.
2. An access token that carries the `org:admin` scope.
3. A personal key or a service account key that is scoped to the organization, which acts with the permissions of its linked account.

The three aren't interchangeable on every endpoint. The endpoints for service accounts, federation issuers, and federation rules take only the `org:admin` access token.